**Routing MCP event traffic by event type without reading the body**

A load balancer in front of an MCP server may need to rate-limit or route requests for an event type such as `incident.created` without opening the JSON body. SEP-3415, the MCP Events extension proposal created 2026-10-05, makes that possible on Streamable HTTP by having the client copy the event name from `params.name` into a header, the same source field used for `tools/call` and `prompts/get`. Doing so is a MUST for `events/poll`, `events/stream`, `events/subscribe` and `events/unsubscribe`. The header that carries the name is `Mcp-Name`, originally defined by SEP-2243.